**Cheat sheet wanted: cloud provider, Python class, pip extra**

*I keep mixing these up when I set up projects with the Anthropic Python SDK. Can someone lay out what goes with what?*

Each provider has its own client class, and all but one need a pip extra:

| Provider | Class | Install |
| --- | --- | --- |
| Claude Models on Google Cloud (Google managed) | `AnthropicVertex` | `anthropic[vertex]` |
| Claude Models on Google Cloud (Anthropic managed) | `AnthropicGoogleCloud` (beta) | `anthropic[google_cloud]` |
| Claude Platform on AWS | `AnthropicAWS` (beta) | `anthropic[aws]` |
| Amazon Bedrock, `bedrock-mantle` endpoint | `AnthropicBedrockMantle` | `anthropic[bedrock]` |
| Amazon Bedrock, `bedrock-runtime` endpoint | `AnthropicBedrock` | `anthropic[bedrock]` |
| Microsoft Foundry | `AnthropicFoundry` | no extra |

The easy mistakes are the pairs. The two Google Cloud offerings use different classes and different extras, while the two Bedrock classes share one extra. Foundry works with the base `anthropic` package alone.